**Can I share one thinking config between Claude Sonnet 5 and Claude Mythos Preview?**

*Both seem to think when I send nothing, so I figured they accept the same values.*

They share the default but differ on two values of `thinking.type` in the Messages API. With no `thinking` field, or with `"adaptive"`, both models use adaptive thinking, where Claude determines whether and how much to think.

The differences run in opposite directions. Claude Sonnet 5 lets you turn thinking off with `"disabled"`, and it returns a 400 error for `"enabled"`. Claude Mythos Preview returns a 400 error for `"disabled"`, and it accepts `"enabled"`, which gives extended thinking against a token budget.

For a shared config, `{"type": "adaptive"}` works on both, and it is also the preferred value on Claude Mythos Preview.